**Q: The shopping backend interface in Claude for commerce spans catalog, cart, orders, policies and more. Surely nothing is worth piloting until all of it is implemented?**

That's more than a pilot needs. With Claude for commerce, Anthropic's open-source blueprint for shopping and merchant agents, a pilot can implement search and product details and stub the rest of the backend interface.

The shopping agent's interface sits over your catalog, cart, preferences, order, policy, and fulfillment services. For a first trial, connect search and product details to real services and leave placeholder implementations for the others. Stubbing suits systems you have but haven't connected yet. For systems you don't have at all, the configuration flags switch them off so that their tools and prompt lines drop out.